Being listed in Anthropic's official Claude Code marketplace doesn't mean that Anthropic wrote a plugin. Anthropic's own plugins, among them `feature-dev`, `code-review`, `commit-commands` and the language server plugins, make up the smaller share. The larger share comes from partners and other authors, including tool vendors whose plugins link Claude Code with their services. This frequently changing catalog is the `claude-plugins-official` marketplace.